When an application built on Claude with Amazon Bedrock needs an answer that depends on information from the developer's own code, the work is split between two parties. Claude asks for the tool and later writes the reply, while the developer's server runs the tool in between and sends its output back. A user asking "What time is it?" triggers exactly this sequence: request, execution, return of results, and a final answer that draws on them. Together these steps make up the complete tool use cycle.